**Will Git traffic from self-hosted Claude Managed Agents go through our `HTTPS_PROXY`?**

Repository URLs are HTTPS, so I assumed clones and pushes would follow the proxy variable and need no network changes.

**Answer:** They won't use it. A self-hosted Claude Managed Agents server connects to the Git host directly, and Git traffic doesn't use `HTTPS_PROXY`. Your network must therefore allow the connection from your server to the Git host. This is separate from listing the host in `git.allowed_hostnames`, the setting that decides which Git hosts sessions can use. For `github.com`, as an example, you list the hostname in the settings file and make sure your network permits the server's direct connection to it.